**Claude Opus 4.8 as a fallback: the absent `thinking` field**

Claude Opus 4.8 doesn't think on a fallback retry that has no `thinking` field. To keep thinking on, include this setting in the first request as well as the retry:

```json
"thinking": {"type": "adaptive"}
```

Timing matters when the retry redeems fallback credit. Introducing the field only at retry time fails the credit token's match against the refused request.